**Glossary: terms for Claude's thinking on the Claude API**

*Thinking.* Reasoning that Claude does before it answers. The feature is stable on the Claude API, Amazon Bedrock, Claude Platform on AWS, Claude Models on Google Cloud and Microsoft Foundry.

*The `thinking` field.* The request field that configures the feature. Its values have no single meaning across models: the model that receives the request decides what each one does. Read `capabilities.thinking.types` from the Models API to learn which values a model accepts.

*`display`.* A setting inside `thinking` that controls how much reasoning text comes back. Each model has its own default. Many default to `"omitted"`, which yields a signature with no text, while `"summarized"` asks for a summary. The values `"updates"` and `"titles"` are in beta and need `thinking-display-updates-2026-08-18` and `thinking-display-titles-2026-12-01` respectively.

*Limits.* Restrictions that a request becomes subject to when it uses thinking. A request that turns thinking on has to be checked against them.

*Thinking block.* A response content block of type `thinking`. An application deals with four aspects of it: the summary, the signature, the way it streams and the way it is returned in later requests.

*Redacted thinking block.* A content block of type `redacted_thinking`, the second form in which thinking appears in a response. It goes back to the API unchanged, along with the rest of its assistant turn.

*Signature.* A value carried by a thinking block, delivered in a stream by the `signature_delta` event. A signature that is cut short, changed or sent empty causes a 400 `invalid_request_error`. A block with a signature and no text is still valid and is sent back like any other.